**Removing ambiguity from the opening of a prompt**

An opening line that can be read several ways leaves Claude's task uncertain. The remedy is to write that first line in plain wording, so that no doubt remains about the work being requested. Two principles guide the rewrite: one is clarity and the other is directness. Together they give the technique its name, "being clear and direct", in the Claude Academy course "Claude with Amazon Bedrock".